Every morning an operations manager sorts diagnosed ledger mismatches into queues, and he needs each one to say who should deal with it and what should happen next. The break-trace skill in the GL Reconciler plugin, from Anthropic's anthropics/financial-services repository, supplies both in the JSON object Claude returns for each traced reconciliation break. Two fields draw on fixed lists of four values:

```json
"owner": "ops | reference-data | accounting | upstream-system",
"action": "monitor | adjust | raise-ticket | suppress"
```

`owner` is one of ops, reference-data, accounting or upstream-system. `action` is one of monitor, adjust, raise-ticket or suppress. The skill's examples show the vocabulary in use: a mapping break is raised to reference-data, and a duplicate trade is suppressed. An action of adjust is not a posting, since break-trace only diagnoses and only the resolver writes adjustments.